`setup.skip: false` is the setting for the first sync when an Argo CD Application is reused for the MCP tunnel that replaces a compromised one in Claude Enterprise. Write down the existing `setup.skip` value before you change it. Once a sync succeeds, put that value back and restore automated sync. The new tunnel's value changes are made in the Application, whose name stays the same; with its stack stopped, the name is safe to reuse.